**Code review: a Terraform pipeline for an EFS bucket on Amazon S3**

*Context: the change automates customer-owned storage for Enterprise Frontier Safeguards (EFS, in beta), which puts workspace data in a bucket in our own AWS account. It uses the Terraform file from the Claude Console's **Create in AWS** step. The first-time setup job passes `review_expiry_days` as 365. The recurring apply job passes nothing.*

**Blocking: the recurring job omits the variable.** `review_expiry_days` has to be passed on every apply. Any apply that leaves it out returns the setting to the default of 2,555 days, so the first recurring run would undo the 365 you chose. Please pass it in both jobs.

**Blocking: confirm the number first.** This variable decides when Safety Case files and our team's responses expire, and a file expires whether or not its review has finished. Anthropic's advice is to ask the account team before setting a low number. Has anyone asked about 365?

**Comment: later edits aren't harmless.** A new value covers files already stored in the bucket. If someone lowers it next year, older files can expire and earlier versions can be removed. A note next to the variable would warn the next editor.

**Comment: read the file before the first run.** It holds the complete policy for each role that gives Anthropic access, listing every action and condition. Please have a reviewer go through those policies before the job executes.